Adding files is the Claude Managed Agents (beta) capability for giving an agent input material. The developer uploads files and mounts them in the session's sandbox, where the agent can read and process them. This is the inbound direction. For the outbound direction, the agent writes its deliverables to `/mnt/session/outputs/` inside the sandbox, and the developer retrieves them through the Files API by listing with the session ID as `scope_id` and downloading by file ID.